An error saying `command not found` or `not recognized` for `claude`, seen after installing Claude Code, points to the PATH as the thing to verify. The successful outcome looks different: a version number printed in the terminal. Either result comes from the same check, which is run in a newly opened terminal window once the Claude Code installer has finished:

```bash
claude --version
```